Priya, a postdoc designing small proteins to stick to a target, has just finished a selection round and wonders whether she must book more GPU hours to weed out obviously poor sequences. For the first layer of checks she does not. Binder Gauntlet, the de novo miniprotein binder design guide in Anthropic's anthropics/life-sciences GitHub repository, puts these checks at step 5 of its step catalogue, the in-loop checks from the `binder-gauntlet` skill. The skill's cheap checks look at sequence composition, at similarity to the target and its known partners, at liabilities, and the like. They run on CPU, wherever Claude Code is running, and they read `designs.csv`, the merged score table. Since they use no GPU time, Priya can run them on every selection round, which is the schedule the catalogue sets.